**Using a closing brace or marker text as a stop sequence with a schema**

*Can I end Claude's JSON output on demand with a stop sequence like `###`, the way I end plain text?*

Not at arbitrary points. A stop sequence is text that ends generation when Claude produces it, and with structured outputs it ends the JSON early only where your schema allows that text. Inside a string value, `###` is permitted, so a match there can leave you with JSON that is cut short. Anywhere the schema doesn't allow it, the text counts as output that doesn't match the schema.

Either way, look at `stop_reason` before parsing, and parse the JSON only when the value is `end_turn`.